The scvi-tools skill's sysVI reference, part of the bio-research plugin in `anthropics/knowledge-work-plugins`, sorts its key metrics for cross-system integration into two categories. Batch mixing is covered by ASW_batch and graph connectivity. Biological conservation is covered by NMI, ARI and ASW_label. The reference lists these five metrics alongside its scib-metrics `Benchmarker` example, where the system label (the technology or study behind each dataset) serves as the batch key.